**Why another session's build can appear on the same simulator**

A simulated device is free for reuse as soon as Claude finishes responding in the session that was using it, so a second parallel session can then install its own build there. This follows from how Claude Code Desktop assigns devices for its iOS Simulator pane, a public beta feature on macOS. If you don't say which simulator to use, Claude chooses among the running ones that other sessions aren't using. Passing over devices that are busy in another session works only on Claude Desktop v18.35363.0 or later.